Two friends each build a side project on the Claude API. One, a crossword-clue generator in the Build usage tier, used `speed: "fast"` with Claude Mythos 5.2 without asking anyone. The other, a poetry app in the Evaluation tier, assumes a request form is the missing step.

The difference is the usage tier. Claude Opus 5.5, Claude Fable 5.2 and Claude Mythos 5.2 come with a default fast mode rate limit in the Start, Build and Scale tiers, and no access request is needed for these models. An organization in the Evaluation tier can use fast mode with them once it moves to Start, Build or Scale.

So the poetry app's next step is a tier change. After that, it can set `speed: "fast"` on Messages API requests for up to 2.5x higher output tokens per second, at premium pricing.